**Test plan: rehearsing a key disablement on a Claude Platform test workspace**

*Goal.* Observe what happens when a customer-managed key (CMEK) is disabled. A CMEK is a key in your own key management service that Anthropic uses to encrypt your data, available through Enterprise Frontier Safeguards (beta) or Enterprise Data Controls. Attaching one is permanent, so use a test workspace with a key of its own.

| Step | Action | Expected result |
| --- | --- | --- |
| 1 | Confirm that the key has had time to take effect. | On a workspace already serving traffic, this can take up to a day. |
| 2 | Disable the key and keep sending requests. | They can succeed for up to an hour. After that they fail. |
| 3 | Check inboxes. | Members who can manage encryption keys usually get an email from Anthropic. |
| 4 | Re-enable the key. | This ends the period in which Anthropic can't decrypt what the key protects. |
| 5 | List the requests that failed. | None of them is retried. |

*Notes for testers.*

- Disable the key, and never delete it. Disabling or revoking is reversed by re-enabling the key or restoring Anthropic's access, whereas deletion can't be undone.
- Early successes in step 2 are within expected behavior and don't mean the test failed.
- The recipient in step 3 changes with the platform. For Claude Platform on AWS and Claude Models on Google Cloud (Anthropic managed), the email usually goes to whoever completed the organization's setup.
- Retention periods continue to run while the key is off, so time spent between steps 2 and 4 counts against them.